**`Claude Code couldn't check this address` on Team or Enterprise**

This message halts an attempt to add an MCP server as a claude.ai connector, and so does an address matching neither an organization connector nor a verified listing. The next step depends on what claude.ai/customize/connectors shows. A connector listed there can be connected and then loaded with `/reload-plugins` or a fresh session. One that isn't listed must first be added under **Organization settings > Connectors** on claude.ai, by an Owner or by you if you're able. After that, rerun `claude mcp add --web`, which Team and Enterprise plans support from Claude Code v2.1.332.